A medical librarian gets two requests in one morning. A cell biologist wants unpublished basic research, and a cardiologist wants early clinical findings. He wonders whether one tool in Claude can serve both.

Claude's bioRxiv connector reaches both of the relevant preprint servers, bioRxiv and medRxiv, which are operated by openRxiv. A preprint is a manuscript shared before peer review. bioRxiv focuses on basic research across more than 25 life science disciplines and hosts over 310,000 preprints, so it suits the cell biologist's question. medRxiv specializes in clinical and health research, which matches the cardiologist's. The librarian can name the server in his prompt to Claude. "Search medRxiv for recent COVID-19 clinical trial preprints from the past week" points at the clinical side, while a request for the latest preprints "on bioRxiv" points at basic life science.